An engineer building an automated assistant notices that it handles the first few lookups well, then forgets its instructions partway through a long chain. She wonders how other teams picked a model for jobs with many dependent steps.

Cogent, a cybersecurity startup, faced that choice. According to the Cogent case study on claude.com, it evaluated multiple model providers using internal security-focused benchmarks, and the deciding factor was performance on complex, multi-step agentic workflows. In Cogent's evaluation, on workflows of 10-15 sequential tool calls, Claude kept its coherence and instruction-following where alternatives lost context. Cogent chose Claude Opus and Haiku models for production deployment in enterprise security environments, where incomplete reasoning has real consequences. The comparison is Cogent's own, drawn from its internal benchmarks.